No penalty amount should appear when Claude works through a missed estimated tax quarter; the instruction is to flag that an underpayment penalty applies and never to estimate how much it is. The reasoning is that penalty and interest are worked out quarter by quarter on Form 2210, using prior-year figures the skill lacks. Both the rule and this explanation are found in the calculation-assumptions reference for tax-season-organizer, a skill in Anthropic's small-business plugin.